Publishing the OAuth app is the fourth step in setting up signing in with Claude, the beta sign-in option for MCP connectors. It submits the app for Anthropic's review so that any Claude user can sign in. A developer who has already published the app doesn't repeat this step. Once the app's status is **Active**, the developer continues to submitting the connector's sign-in option for review.